**Fetching the rest of a truncated rate-limit list**

If a `limit` value left some entries out of a Claude API List Organization Rate Limits response (`GET /v1/organizations/rate_limits`), the remaining ones are fetched by following a cursor. Repeat the request with the cursor from the last response, and stop once the cursor is `null`, which signals that nothing is left. The cursor is an opaque string delivered in `next_page`, and it goes back to the API in the `page` query parameter.